# Code review: component files of a plugin bound for the Claude plugin directory

The Claude plugin directory's component checks confirm that Claude Code can load every hook, skill, command, and agent file in a plugin. These comments cover a pull request that prepares a plugin for submission.

**Comment 1, folder names (blocking).** The branch has `Skills/` and a file called `skill.md`. Claude Code expects exact spelling and capitalization, so rename them to `skills/` and `SKILL.md`. The `hooks/` folder is already correct.

**Comment 2, skill front matter (blocking).** The YAML front matter gives `description` as a list:

```yaml
---
description:
  - Formats release notes
  - Groups changes by area
---
```

It has to be one text value:

```yaml
---
description: Formats release notes and groups changes by area
---
```

Front matter that fails to parse would block too. The rule covers skill, command, and agent files alike.

**Comment 3, command file (warning).** One command has no front matter at all. Absent front matter, like an absent `description`, only warns. Please add both anyway.

**Comment 4, `hooks/hooks.json` (blocking).** A trailing comma makes the file invalid JSON, which the report titles **hooks.json is invalid**. After that is fixed, the top level needs a `hooks` object, a `modules` array for a mod, or both. Inside `hooks`, use only the events and hook types in the hooks reference. The HTTP hook here points at an `http://` address, and it needs `https://`.

**Comment 5, `plugin.json` (warning).** The `hooks` field lists `hooks/hooks.json`. Drop that entry, because Claude Code loads the file automatically.